A developer's log collector saves the newest timestamp it has seen and resumes from exactly that moment, and now and then an event goes missing. On the Claude for Government Compliance API, an event can reach the feed after a newer one, so the saved resume time, called the watermark, has to trail behind.

A typical run requests `since=<watermark>` and forwards every event returned. While `has_more` is true, it fetches the next page by passing the previous response's `last_id` as `after_id`, and it stops when `has_more` is false.

```http
GET https://<claude-for-government-host>/gateway-api/v1/compliance/activities?since=<watermark>&limit=500
x-api-key: <your-compliance-api-key>
```

Only after all pages are drained does the developer advance the watermark, setting it to one hour before the newest `created_at` seen. Deduplicating on each event's `id` keeps the overlap from creating repeat records.